Nearly every applicant for a sales job at Mei's furniture shop comes back from interviews rated 4 or 5. When she asks her staff why, they say the person "seemed great." The interview guide reference in the job-post-builder skill of Anthropic's small-business plugin says to write out behavioral anchors: descriptions of what a 1, a 3 and a 5 look like on the 1–5 scoring scale, done separately for each competency. The reference gives its reasons. Anchors give interviewers a shared frame of reference, they prevent grade inflation, and they keep interviewers from just using their gut. For Mei, that means writing three descriptions per competency. In the reference's example for Ownership & Accountability, a 3 followed through on assigned work reliably, while a 1 waited for direction.